Claude in Chrome and Claude Security don't yet follow an Enterprise organization's restrictions on models and effort levels. The restrictions do hold when members work in Claude Design, Claude Tag, Claude for Microsoft 365, Claude Cowork, or Chat on web, desktop, and mobile. They also hold in Claude Code across the terminal, cloud sessions, and desktop, with CLI version 2.1.199 or later. An administrator planning a rollout can treat this split as the product coverage of model access settings.